`auth_token` (Python) and `authToken` (TypeScript) can carry a gateway's token while the Claude API key travels as a hand-set `X-Api-Key` default header, in the SDKs for API version `2026-10-21`. The token is the client's one credential, and the key goes in `default_headers` or `defaultHeaders`. The gateway has to strip its `Authorization` header before forwarding, as the Claude API expects one credential for each request.

```python
client = Anthropic(auth_token=token, default_headers={"X-Api-Key": api_key})
```

```typescript
const client = new Anthropic({ authToken, defaultHeaders: { "X-Api-Key": apiKey } });
```